"Rewriting Bun in Rust," a talk by Anthropic's Jarred Sumner, was scheduled for 11 June 2026 in Tokyo. The same stage listed Kenta Yamamoto of primeNumber Inc. with "Code less, query more with sub-agents and data," and Hitoshi Tsuyuki and Sumiki Hori of Tsukumo Labs Inc. with "The last mile is the spec." It also carried "Building AI-native across industries with NTT, Mizuho and Mercari," with Carlos Donderis, Takashi Ebihara and Tatsuto Fujii. These sessions belonged to the Founder stage at Code with Claude: Extended Tokyo.